**Could someone show me what an individual Slack channel entry looks like when you list a Claude Tag Bundle's targets? I'd like to see one before I start coding.**

Here is the example 200 response for the beta List Bundle Targets endpoint of the Claude API, `GET /v1/organizations/claude_tag/bundles/{bundle_id}/targets`:

```json
{
  "data": [
    {
      "id": "id",
      "created_at": "2019-12-27T18:11:19.117Z",
      "slack_channel_id": "slack_channel_id",
      "type": "slack_channel"
    }
  ],
  "next_page": "next_page"
}
```

The single item in `data` is a Bundle Target for a Slack channel. It carries four fields: `id`, a `created_at` timestamp, `slack_channel_id`, and `type` with the value `"slack_channel"`. The `id` and `slack_channel_id` values are placeholders. The endpoint also lists Slack workspaces, but this sample illustrates only the channel case.